Renée, a DevOps contractor, wants a repeatable routine for trying a new Claude Code slash command by hand, including a way to watch for errors and warnings while she does it.

The command-development skill in the plugin-dev plugin (Anthropic's claude-plugins-official repository) lays out a five-step procedure in `testing-strategies.md`:

```bash
# 1. Start Claude Code
claude --debug

# 2. Check command appears in help
> /help

# 3. Invoke command without arguments
> /my-command

# 4. Invoke with valid arguments
> /my-command arg1 arg2

# 5. Check debug logs
tail -f ~/.claude/debug-logs/latest
```

At step 2 she looks for her command in the list. Running it bare at step 3 should give a reasonable error or reasonable behavior, and step 4 verifies the expected behavior with valid input. The `tail -f` command follows the latest debug log, where she looks for errors or warnings. The guide calls this Level 3, manual command invocation.